**Unreadable or missing Claude Code key on Debian and Ubuntu**

Because apt opens signing keys as a non-root user, a Claude Code key that only root can read makes `apt update` report `is not signed`. Running `sudo chmod a+r /etc/apt/keyrings/claude-code.asc` lets all users read it. This situation shows up beforehand as `Permission denied` from `gpg --show-keys /etc/apt/keyrings/claude-code.asc`.

A different problem is a download that failed or fetched the wrong content. The remedy there is to make sure `downloads.claude.ai` is reachable and repeat the download command. gpg signals that case with `no valid OpenPGP data found` or `No such file or directory`. After either fix, run the gpg check once more.